Inference hooks are Anthropic's inline control for prompts. Before inference runs, each governed prompt is sent to your organization's AI security server, and that server can deny the prompt in real time. The Compliance API, whose endpoints live under `/v1/compliance/*`, has no part in that moment: it retrieves records after the fact. A team that must act on a prompt ahead of inference needs hooks, while a team looking up what already happened needs the Compliance API.